NetDocuments, a plugin in the Claude marketplace, provides two tools. Its listing names them `search` and `fetch`, and no others appear under the "Tools" heading. The same listing describes the plugin as a way to search and retrieve documents from a NetDocuments repository directly from Claude, under the tagline "Securely access your documents in NetDocuments."